**Q: My alert rule matches `No project document found with the provided id.` exactly, yet it never fires on failed deletes in the Compliance API. Why?**

The delete call uses longer wording. For a text project document (an ID of the form `claude_proj_doc_...`) that does not exist or has been deleted, the document content and metadata endpoints return the 404 message your rule matches. `DELETE /v1/compliance/apps/projects/documents/{document_id}` returns this instead:

```text
No project document found with the provided id, or it has already been deleted.
```

Both responses have the type `not_found_error`, so matching on status 404 plus `error.type` catches them and survives rewording. These messages apply only to text project documents, not to project files.